**Credential delegation when a Claude Desktop SSH session passes through another machine**

When Claude Desktop reaches the remote machine that runs Claude Code by way of an intermediate machine, called a jump host, one forwarding setting from the user's SSH config still takes effect at that intermediate stop. That setting is `GSSAPIDelegateCredentials`. Desktop keeps it off for the destination machine yet honors the user's value at the jump host. If delegation at the jump host isn't wanted, delete `GSSAPIDelegateCredentials` from the SSH config for that host.